Reading `ExpiresAt` from Files API metadata in the Claude API Go SDK tells a program when the file expires. A file that has no expiry still has the field, and its value is the zero `time.Time`. The upload below, made with `client.Files` and no beta header (SDK 1.65.0 or later), leaves out `ExpiresInSeconds`, the field that sets an expiry, so the printed value is the zero time.

```go
meta, err := client.Files.Upload(ctx, anthropic.FileUploadParams{
    File: anthropic.File(f, "upload_me.txt", "text/plain"), // f is an open file
})
if err != nil {
    log.Fatal(err)
}
fmt.Println(meta.ExpiresAt)
```